A trial manager running a long follow-up study expects more participants to leave than usual. She wants to know what attrition figure gets assumed if she says nothing, and whether she can change it.

The clinical-trial-protocol skill in Anthropic's life-sciences repository offers three optional sample size parameters in Step 4. The defaults are identical for continuous and binary endpoints:

```
Optional parameters (press Enter to use defaults):
- Alpha (Type I error rate): 0.05 (5%)
- Power: 0.80 (80%)
- Expected dropout rate: 0.15 (15%)

Would you like to customize these optional parameters? (Yes/No, default: No)
```

Because the default answer is No, pressing Enter leaves her with a dropout rate of 0.15. She should answer Yes, in which case the skill tells Claude to ask for each parameter. She can then raise the dropout rate while keeping alpha at 0.05 and power at 0.80.